When minors can interact directly with a product that incorporates Anthropic's API(s), the organization offering that product is expected to put three kinds of safeguard in place: additional technical measures, regulatory compliance, and disclosure to users. These expectations come from Anthropic's guidance titled "Responsible Use of Anthropic's Models: Guidelines for Organizations Serving Minors," which is addressed to organizations that give minors this direct access.